Claude Fable 5.2 continues to make runs of several tool calls between user updates even with two communication measures in place. One measure is a reminder that the harness appends after silent steps, and the other is system prompt text requesting an opening line and a closing recap. Developers should expect these gaps. The model performs well on long-running asynchronous tasks, so Anthropic recommends it for work in which no one needs frequent updates.